Claude Models on Google Cloud (Anthropic managed) serves Claude API endpoints of the form `/v1/{endpoint}` and accepts requests formatted exactly as the Claude API does: `model` goes in the request body and the version goes in an `anthropic-version` header. Claude Models on Google Cloud (Google managed) instead serves Agent Platform prediction endpoints. There, `model` is part of the URL and `anthropic_version` is a field in the request body.